CodeRabbit, the code review platform listed in the Claude Marketplace, uses Claude to power two of its components: its context engine and its review harness. Claude works directly inside the tools that a team uses, namely the Git environment, the IDE (integrated development environment), Slack and ticketing tools. Its work there is grounded in the team's own codebase and team conventions.